**Q: When can I actually claim that a latency change to my Claude API app worked? Caching surely doesn't need proof.**

It does need proof. Under the claude-api skill's `/claude-api latency-optimize` workflow, a change earns the word "win" only when two conditions are met on your own workload. First, the project's eval (its test of answer quality) has to show that quality held. Second, a measurement has to show that the wait fell.

Caching, streaming and limits get no exemption, because every workload differs. A speedup seen in another application is not evidence for yours. If you turn on caching and your timings improve but you haven't run the eval, you've met only one of the two conditions and can't yet call the change a win.